To get dependable schema-shaped results from a Claude API call that also searches the web, the application has to choose the response block itself. With server tools in play, the JSON to use is in the last `text` block, since `claude-opus-5-6` and other supported models can write JSON or text around a tool call earlier on. The Python and TypeScript parse helpers make the opposite choice and read the first one. For JSON outputs (`output_config.format`) combined with server tools, the method that leaves the choice to the developer is `client.messages.create()`.